**Limiting what an MCP tunnel pod can reach**

Inbound connections to the proxy pod are already blocked in a default Helm install of a Claude Platform MCP tunnel, a research preview feature, because the chart ships with `networkPolicy.ingress.enabled: true`. Restricting outbound traffic is an extra step. Two kinds of destination are handled separately. The upstream MCP servers, described by CIDR ranges or pod label selectors, are listed in `networkPolicy.egress.mcpServers`. The connection from cloudflared to the tunnel edge is permitted through `networkPolicy.egress.cloudflaredEgressCIDRs`. The switch that turns on the egress restriction is `networkPolicy.egress.enabled`, set to `true` in `values.yaml`.